Memory notes in Claude Tag, the Claude app that works in Slack channels, are kept separately for each channel. When Claude works in a public channel, it can additionally save workspace notes, which inform its replies in every channel of that workspace. Private channels are handled differently: notes from a private channel remain in that channel's own store and are not read anywhere else.